Undoing an automatic raise on a member's per-user spend limit has two possible outcomes in the Claude platform's organization API. The member may get back the per-user amount they had before the raise, an outcome named `SpendLimitAutoRaiseRevertsToAmount`. Alternatively, the raised limit is removed and an inherited limit takes effect again, an outcome named `SpendLimitAutoRaiseRevertsToInherited`. The type that joins these two variants is `SpendLimitAutoRaiseRevertsTo`.